**Q: I'm on a Pro plan and saw something about "Buddy" in Claude Code. Is that only for the higher tiers, or can I get it too?**

Pro was included. Anthropic's changelog entry on claude.com, published under the heading that Buddy is now available in Claude Code, listed three account types: Pro, Max, and Ultra. The entry described Buddy as "now hatching" on those accounts and attached an end date, saying it ran through January 3. A Pro subscriber therefore qualified on the same stated terms as Max and Ultra subscribers, during that window. The availability line named only those three plans and made no statement about what happens to Buddy after January 3.